**Q: Our customer's infrastructure team uses Terraform, not CloudFormation. Does the S3 setup for an Enterprise Frontier Safeguards bucket come in both forms, and how many roles are involved?**

Both forms exist. The Amazon S3 setup for a customer-held bucket with Enterprise Frontier Safeguards (EFS) comes as a seven-role CloudFormation template and as a Terraform file.

Anthropic's documentation includes copies of the two files that show each role's full policy, so the team can study the permissions ahead of time. Those copies are for review only: they have a placeholder where Anthropic's AWS organization ID belongs, so don't deploy them or copy a trust policy from them. For the real setup, your customer runs only the file from the Create in AWS step of the **Connect storage** dialog box.